Durable memory for the commerce-agents shopping agent on the Claude Agent SDK is something the host sets up. The default toolset carries only an in-memory `MemoryStore`, plus the session's provenance state, so a host with lasting storage constructs `ShoppingToolset(memory_store=...)` on its own and follows `agent.py` when building the options. Other adjustments need no such step: a project's skills directory can stand in for `../skills` through `skills_dir`, and `config`, `session_id`, `user_id` and `max_turns` join `backend` as arguments of `make_options` in `shopping_agent_sdk`.